**Profile: Allis Yao on building cubic**

Allis Yao previously led engineering teams at Instagram and Meta. With Paul Sanglé-Ferrière she founded cubic, an AI-powered code review platform that uses Claude to help engineering teams ship high-quality code faster. Anthropic's customer case study describes the company as founded by former Instagram and Meta engineers, and it records Yao's views on both the problem and the evidence for cubic's approach.

Her diagnosis is that code review became the biggest bottleneck for engineering teams. "Before it was always about how quickly you could write a feature," she said. "Now, with autogenerated code, the focus shifts to quality—ensuring the architecture is sound, the code is bug-free, and it actually does what you intended."

Yao points to customers' purchasing decisions as the evidence. "We tell customers to do a two-week free trial and compare us against competitors," she said. "The real data is when people choose to buy us over other tools." She also said that cubic was catching more bugs and producing fewer false positives, meaning flagged issues that turn out not to be real.

Alongside her statements, the case study offered a measure of how developers received the product's output. It reported that 98% of the AI-generated review comments on cubic drew positive developer feedback. That percentage is one of the case study's key results, while the remarks about bugs and false positives are Yao's own and carry no figure.